**What belongs in a reconnect helper for session events?**

*Writing a `reconnect()` function for a Rust service on Claude Managed Agents. What does it need to do so that nothing is lost?*

A lossless reconnect has three parts. All of them use the session events resource of the beta API:

```rust
let events = client.beta().sessions().events();
let mut stream = events.stream(&session.id).await?;
```

1. Open the stream again with `events.stream(&session.id)`, as shown above.
2. Read the session's event history with `events.list(&session.id).auto_pager()`.
3. Skip every event whose ID you have already handled.

The history is needed because a stream delivers only later events, and the skipping is needed because the history includes events that you processed before the drop. Call the helper both when `try_next()` fails and when the stream ends before the turn is over.